During setup, a sales manager at a job shop is asked how large a variance should be before it gets flagged. She has no number in mind and says she will decide later. Claude for Manufacturing lets her defer. The variance flag threshold is part of the `### Machining data` held in the plant profile, and when a plant puts off setting it, the profile records it this way:

```markdown
- **Variance flag threshold:** 15% - default, not plant-set
```

The 15% figure then applies, and every flag raised on that threshold says that it is a default the plant did not set. Anyone reading such a flag can see that the cutoff was not chosen by her shop.